# Short glossary for operators of an EFS bucket on Amazon S3

These terms apply to Enterprise Frontier Safeguards (EFS), in beta, when a workspace uses a customer-owned Amazon S3 bucket.

**Storage destination.** The bucket's entry under **Storage destinations** on the Data retention page of the Claude Console. After a move to a new bucket, or after you stop using one, the old bucket and Anthropic's access must remain until this entry is gone and all contents are past the retention period. Some objects stay in the bucket beyond that point.

**Draining.** The status of a bucket that no workspace uses now but one did earlier. The Admin API reports it as `draining`, as this Python SDK call would print for such a bucket:

```python
import anthropic

client = anthropic.Anthropic()

storage = client.beta.organization.external_storage.retrieve(
    "estrg_01SDCCSbTxrXDpWc1phhtcfK"
)

print(f"status: {storage.status.type}")
```

Time alone never clears the status. It ends when the storage destination is deleted or a workspace selects the bucket again. Until then, five things stay in place: the bucket, versioning, lifecycle rules, the KMS key and the IAM roles. If deletion isn't possible, speak with your Anthropic account team before taking away Anthropic's access. Claude Platform on AWS doesn't allow deleting a destination that a workspace has used, so the status persists there, and you should plan to keep both the bucket and the access.

**Grace period.** Up to 24 hours during which requests still succeed although Anthropic can't write Sealed Safety Data to the bucket. Afterward Anthropic might refuse the workspace's requests. Successful responses in this period are no evidence that data is landing.

**Write retries.** Anthropic's repeated attempts to write during a failure. They last a limited time, and the data isn't rerouted to Anthropic-managed storage.